**When to use Tunnel OAuth configuration**

Tunnel OAuth configuration, the Claude Enterprise connector setting that holds OAuth endpoint URLs for an MCP server behind an MCP tunnel, is the method to choose over split metadata in any of these cases:

- Clients on your own network read either metadata document (the authorization server's metadata or the MCP server's `/.well-known/oauth-protected-resource`) to sign in.
- You can't edit both documents.
- You prefer no tunnel hostnames in them.
- The authorization server adds its own issuer to the redirect after sign-in, as Keycloak does.